Gathering information spread over several open pages usually means flipping from tab to tab. Claude in Chrome, the extension for Google Chrome on Pro, Max, Ultra, Team, and Enterprise plans, spares you that switching: once you drag the tabs into Claude's designated tab group, Claude can see and act on every grouped tab together. This ability to handle many tabs at the same time is called multi-tab functionality.